**On-call runbook: an Anthropic Python SDK job has to move behind a proxy**

Use this entry when a Python batch job that calls the Claude API is relocated to a host whose outbound traffic must pass through a proxy.

*Step 1. Find how the client is built.* Search for `Anthropic(` and look at the `http_client` argument, which replaces the HTTP layer that the SDK would otherwise set up for itself.

*Step 2. Check the class being passed.* The right class is `DefaultHttpxClient` for synchronous code and `DefaultAsyncHttpxClient` for async code. Both belong to the SDK and retain its default timeouts and connection limits, which is the reason to choose them over a raw `httpx2.Client`. If the job builds its client from the `httpx` package, remove it. Since version 1.0, `anthropic` runs on `httpx2`, and `httpx` objects are rejected or fail at request time.

*Step 3. Set the proxy address.* The URL goes to the `proxy` argument of the SDK's HTTP client class, and that object goes to the constructor:

```python
from anthropic import Anthropic, DefaultHttpxClient

client = Anthropic(
    http_client=DefaultHttpxClient(proxy="http://my.test.proxy.example.com"),
)
```

*Step 4. Rerun with SDK logs on.* The `ANTHROPIC_LOG` environment variable accepts `debug` or `info`, and either value makes the SDK emit records through Python's standard `logging` module:

```bash
ANTHROPIC_LOG=debug python nightly_job.py
```

*Step 5. Record the outcome.* Note in the ticket which HTTP client class the job used before, which proxy URL it uses now, and which log level was active during the rerun.